A dashboard that marks jobs complete only when the agent comments on them can hang after an interrupt. In Claude Managed Agents (beta), once a session has received a `user.interrupt`, the agent may never take its turn on the notice that a dynamic workflow run has ended. Sending a `user.message` is one remedy, and reading the run's `result` in client code is the other. The signal that the run is over does still arrive, as the `workflow_run.status_ended` event.